To get started quickly, the author of a beekeeping logbook app gave her coding agent a GitHub token with broad access to her account. She has since created a fine-grained personal access token with minimal permissions and wants the already-running session to use it.

GitHub access in Claude Managed Agents (beta) supports rotating the token of a mounted repository in two steps. In Python, where `client` is the SDK client and `session` is the existing session:

```python
repo_resource_id = client.beta.sessions.resources.list(session.id).data[0].id

client.beta.sessions.resources.update(
    repo_resource_id,
    session_id=session.id,
    authorization_token="ghp_your_new_github_token",
)
```

The first call lists the session's resources and takes the ID of the first one, a value such as `sesrsc_01ABC...`. The second call passes that ID as the first argument, with `session_id` and the new `authorization_token` as keywords. Cloning private repositories and creating pull requests both need the `repo` scope, so the narrower token must still allow the actions she uses.